A project manager reorganizes the notes her team's agent has stored, moving several into new folders. Her colleague has a script that refers to specific notes, and he asks which value will survive the move.

The answer is the `id` field, which the `anthropic_beta_bedrock_memories` data source in the Anthropic Terraform provider returns for each memory. It is the memory's unique ID, of the form `mem_...`, and it stays the same when the memory's path changes. It is also the value to pass in order to retrieve, update or delete the memory. A saved path would be outdated after a move, so the script should store IDs.

```hcl
data "anthropic_beta_bedrock_memories" "team" {
  memory_store_id = "memstore_..."
}

output "memory_ids" {
  value = [for m in data.anthropic_beta_bedrock_memories.team.items : m.id]
}
```